**CLAUDE.md as an Agent SDK customization method**

CLAUDE.md is a per-project file that customizes Claude's behavior in the Claude Agent SDK. It is managed on the filesystem, reused within its project, kept under version control together with that project, and project-specific in scope. Its customization level is additions only, so it adds instructions and removes nothing. The tool guidance of the `claude_code` preset, the system prompt used by the Claude Code CLI, is preserved, and the preset's built-in safety is maintained.